**When did Anthropic add linked billing to the Claude Platform, and is it generally available?**

Anthropic introduced linked billing on the Claude Platform on November 17, 2026, and it launched in beta. It was not announced as a general availability release. Linked billing is a way for a third-party platform that offers Claude, such as a coding agent or a workflow automation tool, to let its end customers pay for Claude API usage without sharing an API key. The customer links its Claude Platform organization to the third-party platform, and Anthropic bills the usage directly to that organization. The beta was available on the Claude Platform from the day of the announcement.